**Q: After scaffolding in Python, which parts of the commerce agent are my code and which come from Anthropic's packages?**

A Python project scaffolded by `/scaffold-commerce-agent` (commerce-builder plugin, `anthropics/commerce-agents`) holds its own backend, a `StorefrontBackend` subclass for a shopping agent or a `MerchantBackend` subclass for a merchant agent. It also holds its config (`ShoppingAgentConfig` or `MerchantAgentConfig`), a copy of the role's `skills/`, its own `evals/` and `tests/`, and a shell, in a directory named as an importable module. The prompt, tools, gates and executor are imported from the commerce-agents packages. The project constructs `ShoppingAgent` or `MerchantAgent` with `backend=`, either `skills_dir=` or `skills=`, `config=`, `client=`, and a `memory_store=` taken from `commerce-common/commerce_common/memory.py`.